**Counting queueing time in MCP load test latency**

For the wait for a free worker to count as latency, the clock on each call has to start at its scheduled time. The MCP Inspector can measure this way: late slots queue until a worker is available, and the delay is added into `latencyMs`. Calls in flight never exceed `--load-concurrency`, and `droppedSlots` reports the slots that had not started by the end of the window. A summary marked `"openLoop": true` came from such a run, which is enabled by `--load-open-loop` together with `--load-rate` or `--load-step-by rate`.